Project counts per division are what a car-rental company's analytics notebook should show, with readable division names. The developer sees two organization fields on each Claude project record and picks the prefixed one, which matches nothing in his table of organizations.

In the Compliance API, the join key is `organization_uuid`. Activity Feed, chat, project, and session records carry it, and it has the same value as `uuid` in the List organizations response, for example `91012d09-e48b-438e-a489-1bebfd8fa6f9`. The two fields can be matched directly, with no conversion, and the organization's `name` then comes from List organizations.

The field he picked, `organization_id`, appears on Activity Feed, chat, and project records. It names the same organization in `org_`-prefixed form. On chat and project records it is deprecated, and `organization_uuid` is the field to use instead.